**Where does `EagerInputStreaming` go when a runner owns the tool?**

*Claude API, Go, streaming tool runner. I pass `[]anthropic.BetaTool` and need `EagerInputStreaming` on one tool. Anything to watch for?*

Describe that tool a second time in the request. The beta streaming tool runner in the Go SDK is created like this:

```go
runner := client.Beta.Messages.NewToolRunnerStreaming(tools, anthropic.BetaToolRunnerParams{BetaMessageNewParams: params, MaxIterations: 5})
```

Keep the tool in `tools`, and also put a `BetaToolParam` in `params.Tools`. That entry carries the `EagerInputStreaming` field together with the tool's `Name()`, `Description()` and `InputSchema()`.

The thing to watch is input checking. The runner doesn't validate tool input against the schema, so your handler, the code that runs when the tool is called, must check the input itself before using it.